**Q: Federation rules in Go: create and list. Which methods, which endpoints?**

Both operations are on the Anthropic Go SDK's beta service `client.Beta.Organization.Federation.Rules`, and both use the path /v1/organizations/federation_rules.

`New` sends a POST to that path. It accepts a context and an `anthropic.BetaOrganizationFederationRuleNewParams`, and it returns `*anthropic.BetaFederationRule`, the type that represents one federation rule. `List` sends a GET to the path. It accepts a context and an `anthropic.BetaOrganizationFederationRuleListParams`, and it returns `*pagination.PageCursor[anthropic.BetaFederationRule]`. Each method returns an error as its second value.

```go
// newParams: anthropic.BetaOrganizationFederationRuleNewParams
rule, err := client.Beta.Organization.Federation.Rules.New(ctx, newParams)

// listParams: anthropic.BetaOrganizationFederationRuleListParams
page, err := client.Beta.Organization.Federation.Rules.List(ctx, listParams)
```